**When an unchecked policy is acceptable on a custom tool**

Letting every call pass straight to your application is reasonable when the tool changes nothing and your own code does the checking. The Claude Managed Agents (beta) support-agent example meets both conditions. Its order lookup only reads, returning the status, items and delivery date for one required string, `order_id`. The application runs the call with an API key the agent never holds, and it confirms that the order belongs to whoever sent the ticket. That tool, declared with `"type": "custom"` and `"name": "lookup_order"`, is the agent's sole path to the order API and keeps `always_allow`.